**400 `this endpoint is not supported for this organization type`**

The Admin API endpoint `GET /v1/organizations/academy/enrollments`, which lists Claude Academy course enrollments, returns this 400 error when the organization that the API key belongs to isn't a Claude Enterprise organization. The cause is the key's organization type, so the solution is to make the request with a key from a Claude Enterprise organization.